**I run ecommerce for a distributor with about 2,000 SKUs. Is the Merchkit plugin for Claude meant for a catalog my size, or only for huge retailers?**

A catalog of 2,000 SKUs falls inside the range Merchkit names. Its listing in the Claude marketplace says the plugin is for ecommerce teams at brands, distributors or retailers managing 500 to 5M SKUs. Distributors appear in that audience alongside brands and retailers, so your kind of business is covered too. The listing describes these teams as selling across marketplaces, retail partners and AI shopping surfaces, which is the setting Merchkit's product catalog is aimed at.